When a breaking story draws a flood of reader comments, a news site's Ruby moderation service starts raising `Anthropic::Errors::APITimeoutError`. The same short prompts to Claude succeed on quiet days. The client was set up with a tight limit:

```ruby
anthropic = Anthropic::Client.new(
  timeout: 20 # seconds
)
```

Waiting in line may be using up those 20 seconds. In the Anthropic Ruby SDK, each `Anthropic::Client` has its own HTTP connection pool, 99 connections by default. Once all of them are checked out, further requests wait for a connection to become available, and the queue time is counted toward the request timeout. A comment that queues for 15 seconds has only 5 left for the call itself.

The team can send fewer requests at once or raise `timeout`, on the client or per call in `request_options`. The default for non-streaming requests is 10 minutes, and timed-out requests are retried by default.